The demo building agent is one of the examples that Jess Yan, product manager for Claude Managed Agents, gives in "Product development in the agentic era." Built on Managed Agents, it has access to demo GitHub repos, branding assets and an event deck. It turns prebuilt templates into a polished demo tailored to the relevant audience, such as a conference or a customer meeting.